Canto, the digital asset management software company, made Claude available to all of its employees. CEO Wain Kellum told Anthropic what the company learned from doing so: access alone has little impact on productivity until a person has enough experience with the tool to understand what's possible. Canto could have slow-rolled the process, he said, but chose not to because it wanted to get the company down the learning curve as quickly as possible.